**Data residency has nothing to do with GitHub access in Claude Tag, does it?**

*A colleague says it does. I think he's mixing up two unrelated settings.*

Your colleague is right. An organization that stores its data outside the US is one of the organizations with restricted changes, and those organizations can't add repositories to a Claude Tag Bundle. A Bundle is what gives Claude access to GitHub repositories wherever it's attached in Slack. The restriction reaches one edit that doesn't look like an addition: replacing a wildcard entry such as `acme-labs/*` with named repositories counts as adding them, so that is blocked too. Storing data outside the US is one case within the restricted group, which can include other organizations. The Claude Tag API, which is in beta, serves Claude Enterprise organizations only.